At a media company, staff use Claude through one organization while the engineering team builds on the API through another. Hannah, the head of security, is tired of checking login rules and user lists in two places, and she wonders whether she could try a combined setup and back out later.

Claude's centralized management covers the combined setup. After a company enrolls, a parent organization sits above its Claude Enterprise organizations and its eligible Claude Platform organizations. That parent manages their domains, single sign-on, directory sync (SCIM) and related security settings.

Backing out is not an option, however: enrollment can't be undone. Hannah should treat it as a permanent decision before she goes to admin.claude.com and starts setup. The feature is generally available on Enterprise plans on the web.